During a planning discussion in a team channel, a regional sales lead wants to know how renewals have been trending before the group agrees on targets. His first draft message says only "can we see the numbers?", which leaves open both which numbers and for when.

Claude Tag, connected to the team's data warehouse, handles this kind of request, and two habits shape how to ask. The first is to post in the thread where the discussion is taking place, each time a number is needed. The second is to name the metric and the time period. His better message reads: "@Claude chart renewals by month for the last two quarters." Claude then runs the query and posts the chart in that thread.